**The `claude_code` preset for unattended coding automation**

The `claude_code` preset, which gives a Claude Agent SDK agent the Claude Code CLI's system prompt, still fits coding automation that runs unattended. A CI job that fixes lint errors or reviews diffs is an example. Nobody reads such a job's output live in a terminal, yet the work itself is what the preset is written for. A TypeScript CI agent selects it like this:

```typescript
systemPrompt: { type: "preset", preset: "claude_code" }
```